**Allowed domains field in Claude Code cloud environments**

The **Allowed domains** field lists the hosts that Claude Code cloud sessions can reach beyond the default allowlist of package registries, GitHub, and cloud SDKs. Select **Limited** in the environment's **Network access** selector, then enter one domain per line. A leading `*.` matches every subdomain.

```text
api.example.com
*.internal.example.com
registry.example.com
```

These steps don't apply to organizations with the unified HIPAA configuration applied, which follow a different procedure.